A person who needs a landing page, a one-pager, a product mockup or an interface prototype in their own brand can get a draft from Claude and then adjust it by hand. After they bring in their design system, drafts follow the brand, and on desktop or web any element on the canvas can be dragged, resized or aligned. A request such as "Design a landing page for a productivity app with a hero section and feature list" produces this editable canvas. The feature is Claude Design, offered on paid plans; Team and Enterprise users also need their admin to have enabled it.